Weeks of debate normally follow a benchmark jump at Cognition, as engineers argue about whether a model really performs better on the job. One result broke that pattern. The team initially assumed a bug explained the Frontier Code score, but hands-on use by Cognition's own engineers (dogfooding) matched the benchmark figures, an outcome research head Silas Alberti called "kind of a shocker." The model in question was Claude Fable 5.